Asking the Claude Admin API several times for one MCP tunnel's connection token yields an identical value each time, as long as no rotation of the token has happened in between. Rotation is the event that ends this run of matching answers. The call that behaves this way is Reveal Tunnel Token, `POST /v1/organizations/tunnels/{tunnel_id}/reveal_token`, which is deprecated in favor of `/v1/tunnels` on the Claude API and due for removal when its migration window is over.